During a code review at a travel agency, a senior engineer reads a colleague's pull request that adds Zoom's assistant to the itinerary page. The code loads the script, waits, subscribes to events and opens the chat. He notices that nothing happens when the visitor leaves the page and asks whether the work is finished.

One step is missing. The virtual-agent skill in the Zoom plugin, a partner-built Claude plugin in the anthropics/knowledge-work-plugins repository, ends the Zoom Virtual Agent web lifecycle with its sixth step: "Remove listeners during page teardown." It is the counterpart of step three, where event listeners are registered. If the pull request listens for events such as `engagement_started` and `engagement_ended`, those listeners are removed when the page is torn down. The skill marks only step five, `updateUserContext()`, as optional; removing listeners carries no such label.